"Numbers you can defend in a board meeting" is how one Claude marketplace listing characterizes the figures its plugin returns. The stated ground for that description is that each answer gets reconciled down to the penny. The claim belongs to the listing for Finaloop, the plugin that bills itself as "Your business financial brain" and works on accrual-grade accounting data.